Listing libraries, datasets, profiles and attribute values is what four tool names refer to: `qda_qda_list_libraries`, `qda_qda_list_datasets`, `qda_qda_list_profiles` and `qda_qda_list_attributes_values`. Three more names cover dataset context, query execution and export: `qda_qda_gather_context_for_dataset`, `qda_qda_execute_query` and `qda_qda_export`. Together these seven make up the `qda` group of tools in IDC Quanta, the connector in the Claude marketplace that gives Claude access to IDC's research library.